# Worked example: looking up "CEO of Figma" with the Apollo plugin

Suppose a user of the Apollo plugin for Claude Code and Cowork knows a role and a company but no name. The plugin's enrich-lead skill can be invoked by the user and accepts this form of input, alongside names, LinkedIn URLs and emails:

```
/apollo:enrich-lead CEO of Figma
```

**Identifying the person.** The skill treats a bare title and company as ambiguous. It instructs Claude to hold off on enrichment and first call `mcp__claude_ai_Apollo_MCP__apollo_mixed_people_api_search` with relevant title and domain filters. Enrichment follows only once that search has identified the person.

**Warning, then matching.** Before the enrichment call, Claude is to tell the user that it consumes 1 Apollo credit. The call itself goes to `mcp__claude_ai_Apollo_MCP__apollo_people_match`.

**Adding the company.** With the person enriched, the skill has Claude pass the person's company domain to `mcp__claude_ai_Apollo_MCP__apollo_organizations_enrich`, which pulls firmographic context, meaning facts about the company.

**Showing the result.** The skill tells Claude to format the output exactly like this template:

```
**[Full Name]** | [Title]
[Company Name] · [Industry] · [Employee Count] employees

| Field | Detail |
|---|---|
| Email (work) | ... |
| Email (personal) | ... (if revealed) |
| Phone (direct) | ... |
| Phone (mobile) | ... |
| Phone (corporate) | ... |
| Location | City, State, Country |
| LinkedIn | URL |
| Company Domain | ... |
| Company Revenue | Range |
| Company Funding | Total raised |
| Company HQ | Location |
```

The personal email row carries a condition, "if revealed". Revenue is given as a range and funding as the total raised.